**Adding `"defer_loading": true` to a tool**

`"defer_loading": true` marks a tool for on-demand loading with the Claude API's tool search tool (Claude 4.5 and later models). It sits next to `name`, `description` and `input_schema`:

```json
{
  "name": "search_files",
  "description": "Search through files in the workspace",
  "input_schema": {
    "type": "object",
    "properties": {
      "query": { "type": "string" },
      "file_types": { "type": "array", "items": { "type": "string" } }
    },
    "required": ["query"]
  },
  "defer_loading": true
}
```

This tool loads only once Claude discovers it through search. A definition that omits the field goes into context immediately.